**Got a 400 from Delete RBAC Group on the Claude API. I figured a 400 is just a generic bad request, so is there anything more specific to check?**

There can be. The Delete RBAC Group endpoint has two error codes of its own that arrive with HTTP status 400: `rbac_group_grants_owner_access` and `rbac_group_owner_access_unconfirmed`. Because they share a status, the status alone can't tell them apart. Look at the value of `error.details.error_code` in the response body to see whether you got one of them.

The endpoint is `DELETE /v1/organizations/rbac_groups/{rbac_group_id}`, in beta and available to Claude Enterprise organizations only. Like any Claude API method, it can return the general HTTP errors too.